Under "Reposition / pause", the retail boutique example of the content-strategy skill in Anthropic's Small Business plugin deals with weak categories. Vintage hats, at only 3% of the sample shop's revenue, get three options: bundle them with the bestselling leather jackets ("Complete the look"), offer 20% off to test demand, or pause them until the holiday season for Christmas styling posts. Vintage accessories, whose sales are declining, get similar choices, namely a bundle or a pause until Q4.